Sidecars, proxies, and gateways that handle cross-cutting concerns around agents have multiplied, and most of them can neither be reused nor made to work with one another. The result is an M × N integration problem. Solving it is the stated reason for the Model Context Protocol (MCP) Interceptors Working Group, which was chartered on 2026-04-21 to standardize how context operations get intercepted, validated, and transformed.